**Calling the Claude API from Python: which package and which Python version**

A Python application that needs access to the Claude API can use Anthropic's official SDK, provided it runs on Python 3.10 or a later version. That floor is declared in `pyproject.toml` under `requires-python` and applies to the SDK's v1 line, whose foundation is `httpx2`. The SDK is developed in the anthropic-sdk-python repository and is published on PyPI under the name `anthropic`.